**I use Bash on my Mac and put the Claude Code PATH line in `~/.bashrc`, like I always did on Linux. New Terminal windows still can't find `claude`. Why?**

Terminal on macOS starts Bash as a login shell, which ignores `~/.bashrc`. It reads only the first of `~/.bash_profile`, `~/.bash_login`, or `~/.profile` that exists. Put the Claude Code line in `~/.bash_profile` instead:

```bash
printf '\nexport PATH="$HOME/.local/bin:$PATH"\n' >> ~/.bash_profile
source ~/.bash_profile
```

Check which files you have before running this. If `~/.bash_login` or `~/.profile` already exists and `~/.bash_profile` doesn't, add the line to that existing file and don't create `~/.bash_profile`, since Bash reads just the first of the three it finds. Afterward, confirm the result with `claude --version`.